**Q: My company turned on `allowManagedModsOnly` for Claude Code. I assume that uninstalls my plugin and I lose its skills and MCP servers as well?**

It doesn't. A mod is a plugin whose code registers event handlers that run inside Claude Code, and the same plugin can also carry other parts. When your organization's `allowManagedModsOnly` option stops a mod, the plugin stays installed, and its skills, commands, agents, and MCP servers still load. The same holds when the mod is stopped by `disableAllHooks`, which you can set to `true` in `~/.claude/settings.json`. In both cases the mod stops while those other parts of the plugin continue to load.